A support lead at an appliance maker is tired of pasting manual excerpts into a chat window by hand every time a customer asks about a fault code. She wants Claude to answer from the company's own manuals and help articles instead.

The pattern she needs is Retrieval Augmented Generation, or RAG. With RAG, Claude draws on an organization's internal knowledge bases, its codebases, or any other collection of documents while composing a response. Customer support is one of the workflows that enterprises increasingly improve this way, alongside Q&A over internal company documents, financial and legal analysis, and code generation. To build one, her team can follow the Python notebook "Enhancing RAG with contextual retrieval" in the Claude Cookbook, published September 13, 2024. It begins with a basic retrieval pipeline and then improves retrieval accuracy step by step.